A data engineer at an online furniture retailer is designing a warehouse table for security records pulled from Claude Platform. She needs to know which columns to create before writing the loader.

In a response from the Compliance API Activity Feed (`GET /v1/compliance/activities`), every element of the `data` array is one activity, so one element can become one row. A Security posture activity of type `org_security_control_attestation_updated` includes these fields:

- `id` and `type`
- `created_at`
- `organization_id` and `organization_uuid`
- `actor`
- `control`, `action` and `status`

In a typical activity, `actor` is a nested object, `id` looks like `activity_01Hq7ZtYc4Vb2NmKx8RsPd3W`, and `created_at` looks like `2026-10-20T15:04:00.220114Z`. This list is not exhaustive, since the Security posture events reference describes further fields and values.